**MCP tunnel setup failed. Where's the reason logged? And why does my Docker Compose log mention `tunnel.id`, which I never set?**

The setup component for MCP tunnels in Claude Enterprise logs `init failed` together with the cause. On Helm, with the install name `mcp-tunnel`, read it like this:

```bash
kubectl -n mcp-tunnel logs job/mcp-tunnel-setup
```

On Docker Compose, the log still uses the Helm chart's names, so translate them:

| Name in the log | Docker Compose equivalent |
| --- | --- |
| `tunnel.id` | `TUNNEL_ID` in `.env` |
| `tunnel.domain` | `TUNNEL_DOMAIN` in `.env` |
| A key of the `mcp-tunnel` Secret | A file in `data/` |

If a status code follows `registering certificate`, use the fix for that status. After correcting the cause, run setup again unless that fix calls for a different step.